Structured outputs, which makes Claude's response follow a JSON schema sent with the request, has stable status. It is stable on the Claude API, Amazon Bedrock, Amazon Bedrock (bedrock-runtime), Claude Platform on AWS and Microsoft Foundry. The same status holds for Claude Models on Google Cloud, in both its Anthropic managed and Google managed forms.